**Making the MCP Inspector show `Not acknowledged`**

To see how the MCP Inspector reports an unconfirmed resource subscription on a modern-era connection (MCP revision 2026-07-28), you need a server that refuses a listen request. The Inspector repository includes a composable test server setup that confirms your first subscription and turns down all later ones. Subscribe to one resource, then to another, and the stream-status badge in the Subscriptions header switches to `Not acknowledged`. The config is `subscriptions-never-acknowledged-http.json`, started from the repo root once the test servers are built:

```bash
node test-servers/build/server-composable.js --config test-servers/configs/subscriptions-never-acknowledged-http.json
```